A market analyst, Henrik, uses Claude Code for long research sessions on battery suppliers. He once watched a session run search after search without converging, and he now hovers over the terminal ready to interrupt.

Claude Code has a built-in ceiling for this. Version 2.1.212, released on July 17, 2026, added a session-wide limit on calls to WebSearch, the tool Claude uses to search the web, to stop runaway search loops. The default was set at 200. The limit counts across the whole session and is tunable with the `CLAUDE_CODE_MAX_WEB_SEARCHES_PER_SESSION` environment variable. For a tighter ceiling Henrik can set:

```
CLAUDE_CODE_MAX_WEB_SEARCHES_PER_SESSION=50
```

A survey that needs more than 200 searches in one session calls for a higher number in the same variable.